Launch day is close for a publisher adopting a manuscript-editing assistant. The assistant's developer has created a workspace tied to the publisher's own bucket and is tempted to switch live traffic over because creation succeeded.

With Enterprise Frontier Safeguards (EFS) on Claude Platform, a test comes before real traffic. The developer sends test requests through the linked workspace, each carrying the publisher's user profile ID. The purpose is to confirm that the bucket attach took effect and that objects arrive.

The check in the bucket falls to the customer: the publisher looks for the new objects. On Google Cloud Storage, it looks in the customer's own folders. New objects can take time to appear on both Amazon S3 and Google Cloud Storage, so the test belongs well ahead of launch. Real requests follow once the publisher sees the objects.